Credentials for Claude in Microsoft Foundry do not have to be written into code, because the Anthropic SDK's Foundry client looks in the environment on its own. API key authentication needs the key plus a resource name or a base URL:

```bash
export ANTHROPIC_FOUNDRY_API_KEY="your-key"
export ANTHROPIC_FOUNDRY_RESOURCE="example-resource"
```

All SDKs other than C# also let you replace the resource name with a complete base URL, supplied as `ANTHROPIC_FOUNDRY_BASE_URL`.